**How much people attach per request**

An operations manager wants to know how often finance staff attach files when asking Claude for Excel for help, and how large those uploads are. His script tries to match individual upload records to prompts by timestamp.

For per-turn totals, `agent.query`, the root span that Claude for M365 sends to a custom OpenTelemetry collector, already has a summary:

- `file.upload.count`: files attached to the turn
- `file.upload.image_count`: those with MIME type `image/*`
- `file.upload.document_count`: those that are documents
- `file.upload.other_count`: all others
- `file.upload.total_bytes`: total uploaded bytes

Each file also produces a separate `file.upload` span with its own trace ID, which he needs only for a file-by-file view. Custom collectors are available to Claude Enterprise organizations and to direct-provider deployments on Amazon Bedrock, Google Cloud Vertex AI, Microsoft Foundry, or an LLM gateway.